People in remote regions who lack most services but have a cell phone connection will be helped by AI, one forecast holds, because a personal AI assistant can answer them in their own dialect and cultural context. The same speaker said, "AI has the potential to democratize high-quality services across Latin America, regardless of location or economic status." Both statements appear in Anthropic's case study on Zapia and come from BrainLogic's CTO, Nicolás Loeff.